**When did Claude get the ability to remember things between chats, and who got it first?**

Anthropic introduced memory in the Claude app on September 11, 2025. With the feature, Claude remembers your projects and preferences, along with those of your team, so you don't have to re-explain context each time you start a conversation. Anthropic described the aim as keeping complex work moving forward. The rollout began that same day, and the first people to receive it were users on the Team and Enterprise plans.